Forty store-launch projects were queued for removal from claude.ai by a grocery chain's internal tools team. Partway through, responses began coming back as 429, and the home-made loop waited a fixed one second before each new attempt.

The response itself says how long to pause. When the Compliance API's Delete project endpoint returns 429 for a project in the new projects experience, wait at least the number of seconds in `retry-after`, then repeat the call. If the 429 repeats, back off further. Check for `x-should-retry: false` first, because that header means the call should not be repeated at all.

The loop should not mark a project as untouched after a 429. That status can come after some of the project's sessions were deleted, and they stay deleted. The Compliance API's project endpoints work for Claude Enterprise organizations, with a Compliance Access Key and not an Admin API key.